Once `expires_at` passes, a file in the Claude Files API stops being usable in two ways. A content download with `GET /v1/files/{file_id}/content` returns a 404 error. A Messages API request that references the file's `file_id` fails before inference, so the model never runs on it. The timestamp comes from the `expires_in_seconds` form field given at upload, and files with `expires_at` set to `null` never reach this state.